**Porting a resized-size calculation to another language**

A value that ends in exactly .5 can round in different directions depending on the rule in use. When the Claude API works out the dimensions of a resized image, it picks the even neighbor, so 818.5 goes to 818 and 819.5 goes to 820. A port that always rounds halves up can disagree with the API at those points. The behavior to reproduce is that of Python's built-in `round()`, which matches the API.

```python
round(818.5)  # 818
round(819.5)  # 820
```